A PHP developer at a coffee franchise has one account per region with a point-of-sale vendor, and all regions use the same MCP server address. She can't see how the vendor will know which region's account her reporting agent means.

With workload authorization grants in Claude Managed Agents (beta, available by request), the issuer URL identifies her organization and is identical for all of its accounts, so it can't tell regions apart. The optional `aud_tenant` field of the `wag` credential does. The name abbreviates "audience tenant": the audience is the authorization server that receives the grant, and the tenant is her account on that server. With the field set to a region's account identifier, the authorization server can issue the token for the correct account.

The field is spelled `audTenant` in PHP and Java, and `AudTenant` in C# and Go. It can't be edited after creation.